**`deploymentOrganizationUuid` and the same-organization rule for a copy**

`deploymentOrganizationUuid` must agree across devices when an administrator copies Claude Desktop on third-party (3P) data under MDM: both managed configurations set the same value, or neither sets it. The managed configuration has to be in place on the new device before Claude Desktop launches, and a profile that only points to a bootstrap server counts as MDM. Devices configured from the Enterprise Admin Console have no managed configuration to deploy. There, the user signs in to Claude with the account and organization used on the old device.